**I set a connector to "Blocked" in our Sales role, yet a salesperson is still using it. I thought a block always wins?**

A block in one role doesn't override a grant in another. In Claude Enterprise, the most permissive grant wins across a member's custom roles, so check whether this person holds a second role that grants the connector. The conflict warning on the connector row lists those roles.

Also confirm that the member's role is set to "Custom." Members on a built-in role such as User get permissions from that role, so the custom role's block doesn't apply to them. If you only just made the change, allow up to 15 minutes and have them refresh the browser.